**I'm curious about the research side of things. What does Anthropic's research team actually talk about in the "Building with the Claude 5.5 Family" webinar?**

Anthropic's research team walks through how Claude Opus 5.5 and Claude Sonnet 5.5 were built and what the team found when testing them. The on-demand webinar also addresses which tasks to run on each of the two models. Anthropic says viewers will learn which workloads still gain the most from frontier intelligence and which ones are ready to run faster and cheaper. This research portion comes first in the session, before Anthropic's Applied AI team takes over to put the material into practice.